# How to fill in `bootstrapOidc` for Claude Desktop with Okta

`bootstrapOidc` (since Claude Desktop 1.10628.0) tells the app which OpenID Connect identity provider signs users in before it fetches configuration from your bootstrap server, the HTTPS endpoint that returns each user's settings. These steps use Okta, which requires an exact port match on redirects.

1. Register a desktop app at the identity provider as a public client that uses PKCE. Copy its OAuth client ID into `clientId`, a required string.
2. Identify the provider. Set `issuer` to an HTTPS issuer that supports OIDC discovery. The alternative is to leave `issuer` out and supply both `authorizationUrl` and `tokenUrl`.
3. Derive `issuer` from the discovery URL by removing `/.well-known/openid-configuration`. Then open the discovery document: if its `issuer` value ends with a slash, end yours with a slash as well.
4. List the scopes in `scopes`, separated by spaces. Choose them so that the token's audience equals the audience your bootstrap server validates.
5. Pick an integer for `redirectPort` and register `http://127.0.0.1:<port>/callback` at Okta. If you set `redirectHost` to `localhost`, register `http://localhost:<port>/callback` instead.

The result, with example values:

```json
{
  "clientId": "<client-id>",
  "issuer": "https://idp.example.com",
  "scopes": "<scope-1> <scope-2>",
  "redirectPort": 8765
}
```

For port 8765, the registered redirect is `http://127.0.0.1:8765/callback`. With Entra ID, omit step 5: Entra ID accepts any loopback port, and an unset `redirectPort` makes the app take a free port at each sign-in. When the value goes into an MDM profile, write the whole object as one JSON string.